Deploying functions, buying phone numbers and managing infrastructure through the Twilio command-line interface cost money, alter production state and are difficult to undo, according to Michael Carpenter of Twilio. For that reason he kept those commands away from the MCP server that agents use, limiting it to validating configurations, checking call status, reading logs and sending test messages. He drew this line ahead of any business logic in the Feature Factory, built with Claude Code, and summed it up as "CLI is for humans. MCP is for agents."